Call preparation, prospect research, pipeline review, outreach drafts and competitive battlecards are the jobs covered by one of Anthropic's role-specific Claude plugins. To reach the tools a seller uses, it has connectors for HubSpot, Close, Clay, ZoomInfo, Fireflies, Slack, Notion, Jira and Microsoft 365. In the GitHub repository anthropics/knowledge-work-plugins this plugin is called sales.